**Giving a slow MCP server more time to start in Claude Desktop**

*New admin here. One of the MCP servers we manage for Claude Desktop is slow to come up. Is there a knob for how long the app waits?*

There is: `startupTimeoutSec`, a subfield of entries in `managedMcpServers`, written in full as `managedMcpServers[].startupTimeoutSec`. It takes an integer and sets the maximum wait, in seconds, for that server to start and list its tools. Size it to cover both steps, since the wait includes the tool listing as well as the launch.

Claude Desktop v1.19367.0, released on 2026-07-07, introduced the subfield. Because it belongs to an individual entry, you can set it on the slow server alone and leave your other managed servers untouched.